**`setVideoParams` not taking effect (Zoom RTMS SDK)**

`setVideoParams` in the Zoom RTMS SDK can appear to do nothing. The RTMS troubleshooting guide in the Zoom plugin, part of Anthropic's knowledge-work-plugins repository, describes this as an SDK bug: video parameters are ignored when they are set after the audio parameters. Its workaround is to call `setVideoParams` before `setAudioParams` and then join:

```javascript
// CORRECT ORDER
client.setVideoParams({ codec: 7, fps: 25 });
client.setAudioParams({ codec: 4, sampleRate: 3 });
client.join(payload);
```